**Does fast mode need the beta client in C#?**

*I assumed Claude's fast mode meant going through `client.Beta.Messages` with the beta types. Is that how it's done in the C# SDK?*

You don't need the beta path. In Anthropic's C# SDK, fast mode is switched on with `Speed = Speed.Fast` on `MessageCreateParams`, in a regular non-beta `client.Messages.Create` call. Here it is with `claude-opus-5-5`:

```csharp
var response = await client.Messages.Create(new MessageCreateParams {
    Model = "claude-opus-5-5",
    MaxTokens = 4096,
    Speed = Speed.Fast,
    Messages = [new UserMessageParam { Content = "Hello" }],
});
```

For this call, use the types from `Anthropic.Models.Messages`. The beta namespace defines its own `Speed` and `MessageCreateParams`, and importing both namespaces makes those names ambiguous (CS0104).